`meeting.updated` fires over Zoom WebSockets when meeting settings are changed. The partner-built Zoom plugin's event reference illustrates it with a topic change. In that sample, `payload.object` holds the meeting `id` and the new `topic`, and a sibling field, `payload.old_object`, holds the `topic` as it was before the change.

```json
{
  "event": "meeting.updated",
  "payload": {
    "account_id": "abcD3ojkdbjfg",
    "object": {
      "id": 1234567890,
      "topic": "Updated: Weekly Team Sync"
    },
    "old_object": {
      "topic": "Weekly Team Sync"
    }
  }
}
```